**What do I tell the network team after a failed `doctor` run?**

*I have to file a ticket about our Claude Enterprise MCP tunnel. The client's `doctor` command fails a network check, and I want to point them at the right device.*

It depends on the check. For a DNS or TCP failure, ask them to compare the firewall rules with the outbound connections that the tunnel stack needs.

For a TLS failure, ask one question first: does a forward proxy intercept TLS on the way out? If it does, the remedy is the fix for the `certificate signed by unknown authority` error. If nothing intercepts TLS, the firewall is again the thing to check.